**The Browser pane in Claude Desktop SSH sessions**

The Browser pane in SSH sessions got a breaking change in Claude Desktop v3.1623.0 (2026-10-20). It keeps sign-ins separate for each session, and only until the app is quit. It opens localhost, which here means the user's own computer, and private-network addresses only when the user types them. Intranet sites at public-looking names no longer open in it, even when typed.